**Tracing a symptom back to content size**

Three symptoms on a self-hosted Claude Managed Agents server can share a root in size. If the agent has only part of the text that your tool returned, long text in a custom tool result may have been silently cut. If the session ended, look for a large document or search result that didn't fit the model's context window. If the model read an error in place of an MCP server's answer, the result may have exceeded the 8 MiB limit on MCP tool results.